**Before it computes any statistics, does /explore-data work out basic things like what a single row represents? I assume it checks the key as well.**

Yes on both counts. The /explore-data skill in the data plugin of anthropics/knowledge-work-plugins says to understand a table's structure before analyzing any data, and it lists five table-level questions:

1. How many rows and columns does the table have?
2. What is the grain, meaning one row per what?
3. What is the primary key, and is it unique?
4. When was the data last updated?
5. How far back does the data go?

The grain question covers what a row represents, and the third question covers the key and its uniqueness.